"Templates-first" is the name the law-student plugin's cold-start-interview skill, in Anthropic's claude-for-legal repository, gives to its handling of uploaded outlines. When a student uploads an outline they have already written, the skill has Claude read the document and match its format. The student is not asked to describe the format in words. Past outlines are among the materials the interview requests, alongside old exams, graded essays and syllabi.